A merchant with a Redo store who wants to handle returns, look at analytics and manage the remainder of that store from Claude can do so through a plugin in the Claude marketplace. The plugin is called Redo. Its marketplace page is at claude.com/marketplace/plugins/redo and carries an "Add to Claude" link for adding it.